After deleting several tools from a practice agent, a junior developer worries that he broke the everyday work: looking up stock, writing orders, suggesting how much to buy. In Anthropic's StockPilot workshop from Code with Claude 2026, two groups of eval tasks cover those basics.

Tasks R1 to R5 are lookup, list, purchase order (PO), lead times and adjust. Together they test basic correctness on reads and writes. Tasks R6 and R7 are a reorder recommendation and a 14-day forecast, and they test whether the agent orders the right amount in routine cases. He can run a chosen subset against his working copy, once before editing and again after, to see which results flipped. The workshop's third build cycle, for example, verifies with R7 alongside F2:

```bash
uv run evals --agent starter --task F2,R7
```